An airline's chat agent needs different instructions and a rebooking tool the moment a passenger's flight is cancelled mid-conversation. Until then, each request has carried only the passenger's newest message.

That agent runs on message threads, a Messages API beta (header `message-threads-2026-08-12`) where the server briefly holds the conversation. `system` and `tools` can't change inside a thread. The agent starts a new one instead: a request with `"thread": {"type": "create"}`, the full conversation and the new values.

This switch affects earlier reasoning on Claude Fable 5.2, Claude Mythos 5.2, Claude Fable 5.1, Claude Mythos 5.1, Claude Opus 5.6, Claude Opus 5.5, Claude Sonnet 5.6, Claude Sonnet 5.5 and Claude Haiku 5.5. On those models it invalidates the `thinking` and `redacted_thinking` blocks already in the conversation, and the create request can return a 400. Omitting those blocks avoids the error.